**The multi-turn tool workflow in the Claude API**

The multi-turn tool workflow is the cycle an application follows when Claude can use tools, meaning functions the application runs for it. It has five steps:

1. Send the user message to Claude with the available tools.
2. Receive Claude's reply, containing text, tool requests, or both.
3. Execute all requested tools and create result blocks.
4. Send the tool results back as a user message.
5. Repeat until Claude provides a final answer.